**With EFS on, does no copy of our prompts exist anywhere?**

*I'm new to Enterprise Frontier Safeguards. I read "Zero Data Retention" and concluded that nothing gets written at all.*

A copy does exist, and you hold it. Under Enterprise Frontier Safeguards (EFS), launched in beta on November 23, 2026 for eligible organizations, Anthropic doesn't retain your prompts and responses. Encrypted copies of them, called Sealed Safety Data, go to a bucket in your own cloud account. The storage location determines whether a workspace counts. If a workspace uses Anthropic-managed storage, Anthropic stores that workspace's Sealed Safety Data, and for that reason the workspace isn't on EFS.